Before merging a tricky rewrite of his game's save system, indie developer Kwame likes to have a stronger model look the work over. He uses Claude Code in VS Code through Anthropic's own API, and he wants to know how to keep that habit once the built-in way of getting outside input is switched off.

The built-in way is Claude Code's experimental advisor, which Anthropic said would turn off starting January 5, 2027 for use through its own API and apps, except Claude Enterprise in AWS Marketplace. In the same changelog entry, dated December 21, 2026, Anthropic offered an alternative: users who still want a second opinion from a stronger model can ask Claude to use a subagent with that model.

For Kwame, the step is a request in the conversation. He asks Claude to use a subagent, names the stronger model he wants, and points it at the save-system rewrite.